Switching between small fixes and sprawling investigations all day, a game developer is tired of judging which requests deserve many agents and which need only one. He would rather leave that call to Claude.

The setting for this is ultracode, which is specific to Claude Code. He finds it in the effort menu. Turning it on does two things: it sets the effort level to `xhigh`, and it lets Claude decide automatically when to use a dynamic workflow to handle a task. A dynamic workflow is a run in which Claude writes orchestration scripts that drive many parallel subagents. The alternative is to ask Claude for a workflow explicitly. Anthropic notes that workflows can consume substantially more tokens than a typical Claude Code session, and Claude Code asks for confirmation the first time one triggers.